**Lab notes: two ways to authenticate the Python client for Claude in Microsoft Foundry**

Claude in Microsoft Foundry accepts API keys and Microsoft Entra ID tokens. Either way, requests go to `https://{resource}.services.ai.azure.com/anthropic/v1/*`, where `{resource}` is the name of your Foundry resource, and Anthropic's Python SDK uses one class, `AnthropicFoundry` from the `anthropic` package.

**Part 1: API key.** In the new Foundry portal, select Build, then Models, open your Claude deployment, and copy Key from the Details tab. Target URI, on the same tab, is the endpoint URL. Store the key in an environment variable rather than in committed code, since any holder can call Claude through your resource.

```python
import os
from anthropic import AnthropicFoundry

client = AnthropicFoundry(
    api_key=os.environ.get("ANTHROPIC_FOUNDRY_API_KEY"),
    resource="example-resource",
)
```

Without the SDK, the same key is sent in an `api-key` or `x-api-key` header.

**Part 2: Entra ID token.** This is the method to use for Claude Mythos models. Enable Entra ID authentication on the resource, install `azure-identity`, and pass a token provider.

```python
from anthropic import AnthropicFoundry
from azure.identity import DefaultAzureCredential, get_bearer_token_provider

token_provider = get_bearer_token_provider(
    DefaultAzureCredential(), "https://ai.azure.com/.default"
)
client = AnthropicFoundry(
    resource="example-resource",
    azure_ad_token_provider=token_provider,
)
```

**Part 3: the request.** Both clients send it the same way. The `model` value is the deployment name, shown here at its default for Claude Opus 5.6.

```python
message = client.messages.create(
    model="claude-opus-5-6",
    max_tokens=1024,
    messages=[{"role": "user", "content": "Hello!"}],
)
print(message.content)
```